Small test logs passed, so a developer at a greeting-card printing company shipped a function that drops a plain integer into the URL for each block of hashes. A reviewer asks whether that still holds once the log gets large.

The blocks are tiles of the Access Transparency transparency log (beta, Compliance API), fetched from `GET /v1/compliance/transparency_log/tile/{level}/{index}`. Their paths follow the C2SP tlog-tiles specification exactly, including its grammar for `{level}` and `{index}`. Large trees use index forms such as `x001/234`, which a plain integer does not produce. A partial tile, one that has not filled yet, is addressed with the suffix `.p/{width}`.

The function should build paths by tlog-tiles rules. If it sends a malformed `level`, `index`, or partial-tile width, the API answers `400`, so that status points at the path-building code.